**Q: I asked Claude Tag in Slack to participate less in our channel and it declined. The Configure page won't let me change it either. Is this a bug?**

That behavior matches the `Channel member edits` setting being set to `Block`. In that state, Claude Tag declines to change `How Claude participates`, the choice that governs how much it joins in, when anyone asks in Slack. Channel members also can't change that choice on the channel's Configure page.

A channel manager who has been assigned to the channel can still change `How Claude participates` on the Configure page, so take the request to that person. An Owner or a Claude Tag admin can change it on the channel's page in Organization settings.